Marco, an engineering manager, wants his team's daily check-in scheduled by a script, noted when it begins, and followed by an attendance count. The Zoom plugin in Anthropic's knowledge-work-plugins repository gives a four-step example of meeting creation with event tracking:

```javascript
// Step 1: Subscribe to meeting events (one-time setup)
await updateWebhookSubscription(token, ['meeting.started', 'meeting.ended']);

// Step 2: Create meeting via REST API
const meeting = await createMeeting(token, { topic: 'Team Standup', type: 2 });

// Step 3: When meeting.started webhook arrives, track it
// Step 4: When meeting.ended webhook arrives, process attendance
```

Subscribing happens only once. The meeting is then created through the REST API, and webhooks, Zoom's real-time event notifications, drive the last two steps: tracking at `meeting.started` and attendance processing at `meeting.ended`. The subscription helper is defined as follows:

```javascript
async function updateWebhookSubscription(accessToken, events) {
  const response = await axios.patch(
    'https://api.zoom.us/v2/webhooks/options',
    { events },
    {
      headers: {
        'Authorization': `Bearer ${accessToken}`,
        'Content-Type': 'application/json'
      }
    }
  );
  return response.data;
}
```